An insurance-quoting startup on Claude Platform on AWS wants to know what each agent session cost. The developer writes a report that reads the session identifier from each cost row, finds it empty everywhere, and starts hunting for a parsing bug.

There is no bug. On Claude Platform on AWS, the Usage and Cost Analytics API (in beta) returns `null` on every row for seven dimensions, the fields by which results are broken down:

- `user_profile_id`, `claude_tag_category`, and `claude_tag_user_id`
- the Claude Managed Agents dimensions `agent_id`, `environment_id`, `deployment_id`, and `session_id`

The `/usage` and `/cost` endpoints themselves are both available on that platform, but these fields cannot attribute spend there. The developer should drop the per-session breakdown from this report and build it on a dimension outside that list, such as workspace or model.